# Briefing: The ChEMBL Connector for Claude

**What it is.** The ChEMBL Connector gives Claude access to the ChEMBL Database. In the Claude marketplace it is listed under the short title "ChEMBL", with the tagline "Access the ChEMBL Database" and an "Add to Claude" link. The listing's address is claude.com/marketplace/plugins/chembl-connector.

**What it connects to.** The marketplace listing describes the ChEMBL Database as a manually curated resource of bioactive drug-like compounds. For those compounds the database holds quantitative data of two kinds, binding data and functional data, both measured against biological targets.

**What tools it supplies.** The connector provides six tools. In the order that the listing gives them, they are:

1. `get_admet`
2. `get_bioactivity`
3. `compound_search`
4. `drug_search`
5. `get_mechanism`
6. `target_search`

**How the names divide.** The six names fall evenly into two patterns. Half of them begin with `get_`, and the other half end in `_search`.

| Pattern | Tools |
|---|---|
| Begins with `get_` | `get_admet`, `get_bioactivity`, `get_mechanism` |
| Ends in `_search` | `compound_search`, `drug_search`, `target_search` |

**Keeping the terms apart.** Three similar names are in use. "ChEMBL" is the title of the marketplace entry, the ChEMBL Connector is what gives Claude its access, and the ChEMBL Database is the curated collection of compounds and data that Claude reaches through the connector.